**How should I set up a Claude Sonnet 5 coding assistant for quality without wasting tokens?**

*I assumed that turning effort down and asking the user to confirm each step was the efficient design.*

For coding products on Claude Sonnet 5, the guidance points the other way when you want both performance and token efficiency at their best. Three changes are recommended. First, run at `xhigh` or `high` effort. Effort is the parameter that trades Claude's intelligence against token spend, and `high` is its default on Claude Sonnet 5. Second, build in autonomous features, an auto mode being one example. Third, cut down how many times your users have to interact with the agent. Confirming every step works against that third point, because each confirmation is another required human interaction.